# Review checklist for a new option in anthropic-sdk-rust

A reviewer looking at a new option in Anthropic's anthropic-sdk-rust repository can work from these questions, each drawn from the repository's CLAUDE.md.

- **Do users need it?** Whatever is reachable without a private or internal name is public, documented or not, and has to be supported afterward. An option that only the SDK uses remains private, however convenient exposing it would be.
- **Does something already do this?** There is one way to do each thing, so a second option or function with the same effect isn't added.
- **Has the name been reviewed?** An option name can't change after release, so review comes before the helper (hand-written public code built on the generated client) ships. An unreleased name is simply renamed, with no deprecated alias.
- **Can it contradict another setting?** If so, look for a single setting with more values that removes the contradictory state.
- **Does an on/off option take both values?** A caller must be able to turn a client-level setting off for one request.
- **Can the environment override it?** Not when the caller set the value on purpose, unless the caller asks for that.
- **Is the default in the doc comment?** An option with a default states it there.
- **Does it retire an older option?** The old one keeps working, is marked deprecated with its replacement named, and goes at the next breaking release. It fails when passed only if its behavior can't be honored at all.
- **Does it bring a dependency?** A new runtime dependency is avoided unless absolutely necessary. An optional integration doesn't add its dependency for non-users, and where the package can be missing at runtime, the error names what to install.